After his first success packaging instructions for Claude Code, a backend developer named Devon wants to package everything: the company's error-format standard, notes on how his own repo works, even a one-off request to rename some variables. He asks a colleague which of these deserve the effort.

Claude Academy's AI-native SDLC playbook gives a rule of thumb. Write a skill, which is a folder with a `SKILL.md` file telling Claude when to act and what to do, for institutional knowledge that must be applied consistently. Don't write a skill for components that belong in `CLAUDE.md` or in a prompt.

Sorted that way, Devon's list splits in three. The error-format standard has to come out the same on every team, so it becomes a skill. The notes on his repo are the agent's working knowledge, which `CLAUDE.md` keeps in the repo. The rename is a single request and stays a prompt.